Nobody at a bicycle manufacturer owns the pile of staff asks for more Claude Enterprise budget, so a developer decides a timer-driven job should work through it.

The Spend Limits API, limited to Claude Enterprise organizations, exposes these asks as spend limit increase requests. The scheduled job opens by listing the pending ones, here with the Python SDK and an Enterprise Admin API key holding `read:spend_limits`:

```python
import anthropic

client = anthropic.Anthropic()

increase_requests = client.beta.organization.spend_limits.increase_requests.list(
    status=["pending"], limit=100
)

for increase_request in increase_requests:
    print(f"{increase_request.id}: {increase_request.status}")
```

No second lookup is needed before deciding. Every pending request names the requester in `actor.user_id` and includes a live `spend_summary` with the current effective `amount` and `period_to_date_spend`. The job applies company policy to those values, then approves or denies, which takes `write:spend_limits`. It should read all pages.